**I inherited a Claude Code plugin with the token typed right into the MCP config. What's the clean way to get it out?**

Replace the literal value with an environment variable. The plugin-dev toolkit's MCP authentication reference shows the change from this:

```json
{
  "headers": {
    "Authorization": "Bearer sk-hardcoded-token"
  }
}
```

to this:

```json
{
  "headers": {
    "Authorization": "Bearer ${API_TOKEN}"
  }
}
```

It lays out five migration steps, in order:

1. Add the environment variable to the plugin README.
2. Update the configuration to use `${VAR}`.
3. Test with the variable set.
4. Remove the hardcoded value.
5. Commit the changes.

Here `${VAR}` stands for whatever variable name you choose, such as `API_TOKEN`.